A finance controller, Henrik, keeps reminding Claude in Slack that variance reports follow the team's fixed layout. Colleagues sometimes tell it something different, and he wants his rule to win.

Claude Tag custom instructions fit this. They are standing guidance, such as team conventions or output formats, and Claude reads them in every session at a scope (a channel, a workspace, or the whole organization). They outrank channel memory, the facts Claude saves while working in a channel, which anyone there can shape by telling Claude.

Who can write them depends on the scope. An Owner can set custom instructions for any scope. A Claude Tag admin can set them for workspace and channel scopes. Channel members can set them for the channel scope from the Configure page, which is where Henrik enters the report layout for his finance channel.